Lena administers Claude Desktop for an engineering team and wants Claude to check with the person before it downloads anything with `curl`. Some of the team's laptops also carry their own Claude Code managed settings, and she needed to know whether her rule would show a prompt on those.

The setting is `builtinToolPolicy`, whose `ask` rules show an approval prompt and can include arguments, as in these examples:

```
Bash(curl *)
Read(~/.ssh/**)
```

The first applies in Code. Claude Desktop v5.11492.0 (2026-11-12) changed `builtinToolPolicy` so that `ask` rules with arguments show the approval prompt on devices with their own Claude Code managed settings. The exception is a device whose managed settings set `allowManagedPermissionRulesOnly`. Lena makes `Bash(curl *)` an `ask` rule and checks those laptops' managed settings for that key, since the change doesn't reach devices that set it.